**Q: I figured Claude would tidy up the Westlaw Deep Research report before showing it to me, maybe trim it and strip out the HTML bits. Isn't that what happens?**

No, the instruction is the opposite. The `cocounsel-legal:deep-research` skill in the CoCounsel Legal plugin tells Claude to present the report verbatim. The report arrives in a field named `answer_text`, and Claude is to paste its contents into the response "with no edits, additions, removals, or restructuring."

The skill gives its reason. The payload contains markdown, HTML anchors, inline anchor citations, blockquoted source excerpts and horizontal rules, and "every element is intentional and must remain." The HTML anchors you expected to be removed are therefore among the parts Claude is told to keep.